A cloud administrator moved the company's AI pipeline job onto its existing Google Cloud account, with no stored keys. The first run failed to authenticate, and a colleague suggested checking the Anthropic API key.

That key is irrelevant here. When Claude Code for GitLab CI/CD (beta, maintained by GitLab) uses Amazon Bedrock or Google Cloud's Agent Platform, `ANTHROPIC_API_KEY` is not used, and authentication errors call for a different checklist:

* Verify the OIDC or Workload Identity Federation (WIF) configuration, which lets the cloud provider trust a token that GitLab issues for the job.
* Verify role impersonation.
* Verify the secret names.
* Confirm region and model availability.

On Google Cloud's Agent Platform, the administrator can check that `aud` in the `id_tokens:` block matches the audience configured on the Workload Identity Pool provider, and review `GCP_WORKLOAD_IDENTITY_PROVIDER`, `GCP_SERVICE_ACCOUNT`, `GCP_PROJECT_ID` and `CLOUD_ML_REGION`.